**`authorization_token` and `vault_ids` in a GitHub session (Managed Agents, Ruby SDK)**

`authorization_token` and `vault_ids` supply two separate GitHub credentials to a Claude Managed Agents session. The first is a field on the `github_repository` resource, the entry that mounts the repository. The second attaches a vault, a credential store that holds the GitHub MCP credential. One `client.beta.sessions.create` call takes both.

```ruby
client.beta.sessions.create(
  agent: agent.id,
  environment_id: environment.id,
  async_tools: {type: "enabled"},
  vault_ids: [vault.id],
  resources: [
    {
      type: "github_repository",
      url: "https://github.com/org/repo",
      mount_path: "/workspace/repo",
      authorization_token: "ghp_your_github_token"
    }
  ]
)
```